# The approval block of the geometry estimate contract

The claude-for-manufacturing plugin, in Anthropic's GitHub repository anthropics/claude-plugins-official, defines handoff contracts: fixed shapes that one skill emits and another consumes. One of them, the geometry estimate, describes a part as the plant would make it, read from the customer's drawing. The `rfq-to-quote` skill emits it at its design step, or an estimator types it by hand, and the `quote-build` skill consumes it at the hours step.

Every geometry estimate carries an approval block with four fields.

| Field | Type | When needed | Meaning |
|---|---|---|---|
| `approval.status` | enum | Required | `draft`, `confirmed` or `declined` |
| `approval.by` | string or null | Required when not `draft` | The estimator who ruled |
| `approval.at` | timestamp with zone or null | Required when not `draft` | Governed by rule 4 of the contracts |
| `approval.note` | string or null | Optional | What the estimator changed or ruled on |

The status has exactly three values, and control over it is divided between the skill and a person. The contract states: "The skill emits `draft`, always." The skill that built the model never marks it confirmed. Moving the status away from `draft` belongs to the estimator alone, and it happens at Gate 3, the point where the estimator reviews the proposed operation list and any inferred datums.

Once the status becomes `confirmed` or `declined`, the record has to say who ruled and when, so `approval.by` and `approval.at` must both be filled in. While the estimate is still a draft, both may be null. The note is never mandatory. It exists to record the substance of the ruling, and the contract gives a corrected datum and a removed operation as examples.